An engineer is adding a lesson-planning agent to a platform for language tutors. Her company routes model traffic through an internal relay service, and every agent turn fails. She has confirmed that the relay's address is right and that the credential is valid. The relay's log shows that requests arrive and that it rejects part of each one.

In self-hosted Claude Managed Agents, that relay is the model gateway, and the log entry identifies where the repair belongs. When a model gateway refuses part of the request, change the gateway so that it meets the model gateway requirements for self-hosted Claude Managed Agents.

One kind of refusal has a second way out. If the gateway rejects streamed calls and can't be made to accept them, streaming can be turned off on the server, which requires the `gateway` provider.